**Q: Say I let Claude Tag use my calendar in a channel thread. Could a teammate jump in and tell it to move my meetings around?**

No. Your personal connectors, the tools set up in your own Claude account, serve only your requests. No one else in the thread can direct that work.

For your own requests, Claude acts under your name in those tools, the same as it does in a DM, and that includes making changes. Teammates can still see the replies Claude posts in the channel. Team connections behave differently: those tools are linked to the channel itself, and anyone there can use them at the access level of Claude's own account.